One blank remains in the config file for a choir's rehearsal-notes app: the workspace identifier. The volunteer developer knows her Google Cloud project ID and holds `roles/claude.user`, yet she can't open the page where the missing value is supposed to appear.

In Claude Models on Google Cloud (Anthropic managed), a workspace holds resources such as files and batches, and its ID is needed to make calls. The ID is listed in the Claude Console under **Settings > Workspaces** and is recognizable by its `wrkspc_` prefix, as in `wrkspc_01AbCdEf23GhIj`. The Claude Console opens from **Open Claude Console** on the Claude page in the Google Cloud console, and of the three predefined IAM roles only `roles/claude.admin` on the project permits that. Since her role doesn't, she asks someone who can open the Claude Console to look up the ID and send it to her.